An agency is rebuilding a school-cafeteria ordering portal: the existing site is PHP and its replacement is being written in Go. During the overlap both versions must work with the same Claude Managed Agents agent, and the developer keeps mixing up how each language spells the route to it.

Managed Agents support is beta in both Anthropic SDKs, and the two spellings differ in capitalization and punctuation. In the Go SDK, the names are capitalized and joined with dots:

```go
client.Beta.Agents
```

In the PHP SDK, they are lowercase and joined with arrows on the client variable:

```php
$client->beta->agents
```

Neither form puts parentheses on these steps, unlike the Java and Rust form `client.beta().agents()`. Method signatures for each side are in `anthropic-sdk-go` and `anthropic-sdk-php` under `github.com/anthropics/`.